More than 515 million verified contacts (515M+), more than 29 million companies (29M+) and 26 types of dated buying signals make up the coverage claimed by Lusha for the data behind its Claude plugin. The company states these figures on its page in the Claude marketplace, where it calls the product "a business contacts database and sales intelligence platform."